At a small brewery, the owner's nephew maintains a Ruby tool that answers questions about supplier spec sheets. His current method is to copy text out of each PDF by hand and paste it into the prompt.

The Claude Files API replaces that with two steps. He first sends the file with `client.files.upload`, which returns an object. That object's `id` then goes into a content block of a `client.messages.create` request as `file_id`.

```ruby
require "pathname"

file = client.files.upload(
  file: Anthropic::FilePart.new(Pathname("malt_specs.pdf"), content_type: "application/pdf")
)

client.messages.create(
  model: :"claude-opus-5-6",
  max_tokens: 16000,
  messages: [{
    role: "user",
    content: [
      { type: "document", source: { type: "file", file_id: file.id } },
      { type: "text", text: "List the malts in this sheet." }
    ]
  }]
)
```

Here `client` is the Anthropic Ruby SDK client. The Files API is out of beta, so no beta header is sent, and SDK version 1.64.0 or later is required.